**Turning on Resumable Messages**

To enable Resumable Messages, the Claude API beta for continuing paused turns, a request needs two things: the `anthropic-beta` header `resumption-2026-10-08` and a `resumption` parameter whose type is `enabled`. The first request has no token. In the Anthropic Python SDK, `betas` sets the header:

```python
client = anthropic.Anthropic()

with client.beta.messages.stream(
    model="claude-opus-5-6",
    max_tokens=32768,
    messages=[{"role": "user", "content": "Write a 20,000-word guide to SQL indexes."}],
    resumption={"type": "enabled"},
    betas=["resumption-2026-10-08"],
) as stream:
    response = stream.get_final_message()
```